**Q: We generate API keys dynamically. Can Claude Code refresh them, and how long is a key kept?**

Claude Code version 0.2.74 added support for refreshing dynamically generated API keys, meaning keys supplied via `apiKeyHelper`. The release set a TTL (time to live) of 5 minutes. A later release, 0.2.117, introduced an environment variable named `CLAUDE_CODE_API_KEY_HELPER_TTL_MS`.

Version 0.2.74 contained one more change, unrelated to keys: the Task tool became able to perform writes and run bash commands.